A developer advocate wants to add a demo for a new helper in the Anthropic TypeScript SDK. Her draft fakes the server, imports an internal utility, hardcodes a key, and still has the tracing lines she used while building it.

CLAUDE.md in the anthropic-sdk-typescript repository defines what counts as an example, and the draft misses on each point. An example is a runnable program against a real backend. It uses only the public API, reads credentials and configuration from the environment, and has no debug output or workarounds. Reading a key from the environment looks like this in the SDK's README:

```js
const client = new Anthropic({
  apiKey: process.env['ANTHROPIC_API_KEY'], // This is the default and can be omitted
});
```

Her instinct to write the demo fits the guide, which says that a new public helper usually comes with an example.